Priya runs regional sales for a furniture wholesaler. Her company's developer connected their sales database to Claude Desktop through a Model Context Protocol (MCP) server. Each time she asks about quarterly numbers, she gets long paragraphs of figures, copies them into a spreadsheet and builds her own chart so she can poke at them.

MCP Apps fit this need. They are interactive UI applications that render inside MCP hosts, the applications such as Claude Desktop where the conversation takes place. With MCP Apps, the developer can have the server return an interactive HTML interface, such as a data visualization, a form or a dashboard, and it appears directly in the chat. The feature exists for moments like Priya's, when a person needs to work with the data and a text response only lets her read about it.